The `ticket-analyzer` example agent, from the create-cowork-plugin skill in Anthropic's knowledge-work-plugins repository, specifies the format of its output at the end of its prompt. Results go in a table with five columns (Ticket, Type, Effort, Dependencies and Priority), and a short explanation follows:

```markdown
**Output Format:**
| Ticket | Type | Effort | Dependencies | Priority |
|---|---|---|---|---|
| ... | ... | ... | ... | ... |

Followed by a brief rationale for the top 5 priorities.
```